**Q: What limitation periods does the legal-clinic plugin use as ballpark figures for California civil claims?**

The California plausibility bands in the legal-clinic plugin, part of Anthropic's claude-for-legal repository, list four rough statutes of limitations, each citing the California Code of Civil Procedure (CCP). Personal injury is about 2 years from injury (CCP § 335.1), with a note about discovery rule complications. A written contract claim is about 4 years from breach (CCP § 337), while an oral contract claim is about 2 years from breach (CCP § 339). Fraud is about 3 years from discovery (CCP § 338(d)).

The plugin uses these ranges to flag a student-entered date that falls outside them; it does not compute the limitation date. Citations in the file are `[model knowledge — verify]` unless the supervisor has replaced them.